`advisor_tool_result_error` is the `type` of the error object that can fill the `content` of an `advisor_tool_result` block in the Claude API's advisor tool (beta). It is one member of that block's content union. When a request exceeds the `max_uses` cap set on the tool definition, which counts consultations of the advisor model per request, the content is:

```json
{"type": "advisor_tool_result_error", "error_code": "max_uses_exceeded"}
```

The `error_code` value identifies the exceeded cap as the cause.